# Code Review: A New Managed Agent on Every Run (Python SDK)

**Submitted:** one Python script for Claude Managed Agents whose request handler calls `agents.create()` and then `sessions.create()`, with no condition around either. An agent is the reusable configuration, and a session is a single run of it.

**Finding 1: creation sits in the hot path.** Each invocation makes another agent. This is the number one anti-pattern in Managed Agents. If the code must stay in one script, guard the creation step:

```python
if not os.getenv("AGENT_ID"):
    # ONE-TIME SETUP - run once, save the IDs
    ...  # environments.create(), then agents.create()
```

That order, environment first and agent second, with the IDs saved, is the SDK fallback for setup.

**Finding 2: prefer files for setup.** The primary route is to define the agent in `agents/<name>.md`, with `name`, `model`, `tools`, `mcp_servers` and `skills` in YAML frontmatter and the system prompt as the body, plus `environments/<name>.yaml`. Sync both with `ant apply`, using `ant` 2.18.0 or later (`ant --version` shows what is installed). A team on Claude Platform on AWS sets `AWS_REGION` and `ANTHROPIC_AWS_WORKSPACE_ID` and skips `ant auth login`.

**Finding 3: runtime should only start sessions.** For conversational and Outcome kickoffs, load both IDs from config and call `sessions.create(agent=AGENT_ID, environment_id=ENV_ID, async_tools={"type": "enabled"}, resources=[...], vault_ids=[...])`. Next open the event stream, send the kickoff, and loop until the terminal gate. The gate breaks on `session.status_terminated`, or on `session.status_idle` with a `stop_reason` other than `requires_action`.

**Suggestion:** print `https://platform.claude.com/workspaces/default/agents/sessions/{session.id}`, with the workspace slug substituted for `default`, so the run can be watched live in Console.